The address ai.inheat.hu is the connection target for the Claude plugin that answers questions about buildings, apartments and controllers managed in InHeat Admin. That plugin is read-only and meant for InHeat's European Union customers. The component that makes the connection to ai.inheat.hu is a connector listed as Inheat Control, and it comes as part of the InHeat Control plugin on the Claude marketplace.